The head of a fraud desk is willing to let an agent close obvious cases, but she wants borderline ones on a person's screen. She needs rules that are more exact than "use your judgment."

The Claude Cookbook's fraud-review agent on Claude Managed Agents and MongoDB Atlas spells them out in its system prompt. For a transaction that passed mandate validation, the agent must call `escalate`, the custom tool that sends a case to a human reviewer, instead of `record_decision` when any of these holds:

- The amount is a structuring amount ($4,900-$4,999).
- The amount is high-value (>= $50,000) and the agent would otherwise approve it.
- `detect_fraud_ring`, the tool that traces sender-to-recipient chains, reports `suspicious_patterns`.
- The agent's confidence is medium (~75-85).

Each escalation includes a `recommended_decision` and a short reason. Only a clear-cut case that matches none of the four conditions is recorded directly as approve or reject through `record_decision`.